# Questions and answers: managed controls for uploads, web fetches, plugins and hooks in Claude Code

**Which Claude Code managed settings restrict tools that upload to claude.ai?**
For tools such as Artifact, use `permissions.deny` and `enableArtifact`. Their activity is recorded in the `tool_decision` and `tool_result` OpenTelemetry events.

**Does WebFetch use the same controls?**
It shares `permissions.deny`, but its second control is `allowManagedPermissionRulesOnly`. The events to query are again `tool_decision` and `tool_result`.

**What restricts plugins, and how are they audited?**
Plugins are a path that can carry session content off a machine. The managed settings for them are `strictKnownMarketplaces`, `disableSideloadFlags`, `syncClaudeAiPlugins` and `syncClaudeAiSkills`. Two events record them, `plugin_installed` and `plugin_loaded`.

**Which events cover hooks?**
There are three: `hook_registered`, `hook_execution_start` and `hook_execution_complete`. The matching managed settings are `allowManagedHooksOnly` and `allowedHttpHookUrls`.

**Is an empty managed `allowedHttpHookUrls` list enough to stop HTTP hooks?**
No. Claude Code merges entries for this key across settings files, which lets a developer add to a managed list that is empty. To decide which hooks run, set `allowManagedHooksOnly`.

**Can one event query cover all four paths?**
A query on `tool_decision` and `tool_result` covers WebFetch and the tools that upload to claude.ai. Plugins and hooks have their own events, so an audit of those paths needs the `plugin_` and `hook_` events named above.